Marcus manages a small architecture studio on a Claude Team plan. He wants Claude to assemble a project summary from drawings and meeting notes, and the quickest route looks like giving it everything on his laptop. Some of those files hold sensitive information that the summary doesn't need.

In Cowork, users should avoid granting Claude access to files with sensitive information. Cowork acts on tasks and has internet access, which exposes it to prompt injection attacks, where outside content tries to slip instructions to Claude. Anthropic's safety measures, including model training and content classifiers, leave a risk that is non-zero on Team and Enterprise plans.

Marcus therefore copies only the drawings and notes for this project into a separate folder. He checks that nothing sensitive came along, grants Cowork access to those files, and leaves the rest out of the task.